Dots in a path string let a Go program reach below the top level of a Claude API request body. Writing `"data.last_name"` addresses the `last_name` field inside `data`, and a longer path such as `"some.json.path"` goes a level deeper. The Anthropic Go SDK accepts these paths as the first argument of `option.WithJSONSet()`, and the notation is sjson (github.com/tidwall/sjson).

```go
option.WithJSONSet("some.json.path", map[string]string{"my": "object"})
```